**Q: New to this. If I pass several photos and an audio clip to Seedance 2.0 R2V in the QuickDesign CLI, how do I point at a specific one in my prompt?**

You use positional labels. According to the QuickDesign skill, Seedance 2.0 Reference-to-Video numbers each input by its position and type. Images passed with `--reference-image <url|path>`, which is repeatable, become `@Image1`, `@Image2` and so on. Audio passed with `--reference-audio <url|path>` is repeatable up to a maximum of 3 and becomes `@Audio1`, `@Audio2` and `@Audio3`. Video passed with the repeatable `--reference-video <url|path>` becomes `@Video1`, `@Video2` and onward. So the second photo you supply is `@Image2` in the prompt text, and your single audio clip is `@Audio1`. Each flag takes either a URL or a path.